**We've got Claude Models on Google Cloud (Anthropic managed) working in one project and want it in a second. Do we go back to Marketplace and begin again?**

You can skip Marketplace. The full account setup consists of four steps:

1. Subscribe in Google Cloud Marketplace.
2. Enable the services.
3. Set up your Anthropic organization.
4. Open the Claude Console.

For an additional project, repeat the steps in that project starting from step 2. In practice, you enable `claude.googleapis.com` and `anthropic-managed-claude.cloudpartnerservices.goog` on the second project, click **Activate** on the Claude page in the Google Cloud console to go through organization setup, and then click **Open Claude Console** once the organization is active. Only the subscription in step 1 is left out.